A consultant is quoting two jobs at once: a parts-lookup assistant for a tractor dealer whose systems sit on Azure, and a playlist-description writer for a radio network on Google Cloud. Neither client wants a new invoice from a new supplier.

Claude can be used on both clouds while each client keeps its current account and billing. For the tractor dealer, the route is Microsoft Foundry, which serves Claude through Azure-native endpoints and bills through the Azure Marketplace. For the radio network, the route is Claude Models on Google Cloud, billed through Google Cloud.

One detail belongs in the second quote. Claude Models on Google Cloud are operated by Anthropic or by Google, so the consultant shouldn't write that a single company always runs that offering. The biller in that case is Google Cloud, whichever of the two operates it.